Bookings for a small chain of yoga studios run on a PHP site, and the owner wants Claude Opus 4.6 to write class reminders. The company's IT contact won't hand out AWS access keys but has supplied one token for Amazon Bedrock.

Bearer token authentication suits this case, since it gives access to Bedrock without AWS credentials or IAM roles to manage. In Anthropic's PHP SDK, `Bedrock\Client::withApiKey` takes two arguments in order: the token, then the region.

```php
<?php

use Anthropic\Bedrock;

$client = Bedrock\Client::withApiKey('your-bearer-token', 'us-west-2');

$message = $client->messages->create(
    maxTokens: 1024,
    messages: [
        ['role' => 'user', 'content' => 'Hello!']
    ],
    model: 'us.anthropic.claude-opus-4-6-v1',
);
echo $message->content[0]->text;
```

The reply text sits at `$message->content[0]->text`. Pin the SDK to the last major version before API version `2026-10-21`: on the `bedrock-runtime` endpoint, models numbered 4.6 or lower don't support that version, and requests that send it can return a 400 error.